Hiro maintains a connector that his coworkers use with Claude. He suspects it sees more use in some Claude products than in others and wants daily figures for each before he plans his next round of work.

The Claude platform's organization Analytics API has an object per product, each giving activity metrics for a single connector on a given day. For Claude.ai, the object is `AnalyticsConnectorChatMetrics`. For Claude Code, it is `AnalyticsConnectorClaudeCodeMetrics`. For Cowork, it is `AnalyticsConnectorCoworkMetrics`. The subject of each is a connector, which sets them apart from similarly named objects such as `AnalyticsChatMetrics` and `AnalyticsCoworkMetrics`, whose subject is a single user. Hiro can take the three connector objects for the same date and set them side by side to see his connector's activity in Claude.ai, Claude Code and Cowork.